Every time Owen reruns his provisioning script, the step that grants his pipeline Claude API access fails with a 409. The first run worked, and nothing in the request has changed.

The unchanged `name` is the reason. In a Create Federation Rule request (`POST /v1/organizations/federation_rules`), `name` is a slug identifier that must be unique within the organization, and a duplicate returns 409. The first run already created a rule under that name.

The format is restricted too: lowercase letters, digits and hyphens, from 1 to 255 characters. A label like `Prod Deploy Pipeline` does not fit, while this does:

```json
{"name": "prod-deploy-pipeline"}
```

Owen changes the script to skip creation when the rule exists, and gives any additional rule its own slug. Readable wording goes in the optional `description` field, which takes free text up to 2000 characters.